A QA lead needs to understand every stage a scheduled email passes through, what moves it from one stage to the next, and what the user sees at each point.

The html-plan plugin's `doc-machine` element draws a lifecycle with the screen for each state. Its text declares the machine and its initial state, then states in the form `state id [final]  # one short sentence`, then arrows in the form `from -event-> to : label`:

```
machine msg initial scheduled
state scheduled   # Saved. Waiting for its time.
state sending     # The worker holds it.
state sent      final   # Moved to Sent.

scheduled -due->    sending   : at send_at
sending   -ok->     sent      : 250
```

An arrow shows its label, or the event name if it has no label. Because the text appears on the arrow, labels should be kept to a key, a code or two words.